Kenji builds internal tooling and keeps several work-in-progress extensions for Claude Code in one folder. Each time he drops a new one in, he quits and relaunches to test it. If he passes that folder of plugins with `--plugin-dir`, the relaunch isn't needed: in interactive sessions on Claude Code v2.1.265 or later, adding or removing a plugin in the folder applies right away. One case behaves differently. If applying the change would trigger a full re-read, where the whole conversation is reprocessed because the prompt cache no longer matches, Claude Code holds the change and shows a notice to run `/reload-plugins`. A reload that would cause a full re-read shows its own warning and stops, and `/reload-plugins --force` applies it anyway.